`AGENTS.md` is a file that Claude Code can read in place of CLAUDE.md, the markdown file that normally gives Claude persistent instructions for a project. A repository's `AGENTS.md` files can act as its project instructions, so an existing one is usable as the standing context that carries across Claude Code sessions, each of which begins with a fresh context window.